Legacy ZDR, short for Legacy zero data retention, is a data handling arrangement for Claude in Microsoft Foundry that comes with three conditions. The customer must be eligible, must request it, and must receive Anthropic's approval. Covered Models have their own rule: Claude Opus 5.6 and the others in that group require 30-day retention unless you qualify to use them with zero data retention, which is a question for your account team.